# Decision Guide: Extended Thinking, Manual Reasoning Prompts or a Chain

Anthropic's November 10, 2025 article "Best practices for prompt engineering for 2026" holds that the art of prompt engineering lies in selecting the right combination of techniques for a specific need, not in using all of them. Its own sample prompt for extracting quarterly-report metrics as JSON combines five: explicit instructions, context, an example structure, permission to express uncertainty and format control. The questions below apply the article's advice to harder tasks.

**Is extended thinking available?** This Claude feature automates structured reasoning. Where it is available, the article generally prefers it to manual chain of thought (CoT) prompting, which means asking in the prompt for step-by-step reasoning before the answer. Where it is not, as in the article's example of the free Claude.ai plan, manual CoT is the option.

**Must the reasoning be reviewable, or must certain factors be weighed?** Manual CoT suits both needs, and it also suits tasks that require multiple analytical steps. Having extended thinking does not rule it out, since the article calls the two complementary and says explicit CoT can still benefit complex tasks.

**Does one prompt give inconsistent results?** Consider prompt chaining, in which separate prompts handle successive stages. The article also recommends it for complex requests that need breaking into steps, for iterative refinement, for multi-stage analysis and where intermediate validation adds value. Its example summarizes a medical paper, gathers graded feedback on the summary and then improves it.

**Can the task tolerate more latency?** A chain makes multiple API calls and so takes longer. The article says the return is often a dramatic gain in accuracy and reliability for complex tasks, because every step is easier than the whole.